**Q: What's the point of MCP copying JSON-RPC fields into HTTP headers? The data is already in the body.**

The copy is for the infrastructure that sits between client and server. SEP-2243, a Model Context Protocol (MCP) proposal created on 2026-02-04, mirrors key fields from the JSON-RPC payload into standard HTTP headers for the Streamable HTTP transport. A load balancer, proxy or observability tool can then read those headers to route and process MCP traffic without deep packet inspection, meaning it does not have to dig into the message body. Skipping that work lowers latency and computational overhead.

SEP-2243 is Final and records the design as accepted, so the current MCP specification is the authority on exact requirements.